Before a team demo, Ingrid, a developer at a bicycle rental company, submits four test prompts to Claude as one bulk job. The first several checks all say that it is still running, and she wonders whether she can promise her colleagues an answer within half a minute.

She can't promise that on the evidence of one run. The Message Batches API processes requests asynchronously. In the Claude Cookbook's tutorial of October 8, 2024, the four-request mixed batch was created at 00:23:58 UTC and ended at 00:24:27 UTC, about 29 seconds later, after six polls had returned `in_progress`. That figure is the timing of a single example, not a guarantee. Several `in_progress` replies are consistent with the example, so Ingrid should keep polling through the Python SDK's beta namespace until the status is `ended`.

```python
import time
import anthropic

client = anthropic.Anthropic()
while client.beta.messages.batches.retrieve(batch_id).processing_status != "ended":
    time.sleep(5)
```